Say your Access Transparency log (beta) begins writing `0x02` leaves while you run a verifier older than `v0.2.0`. Events with `0x01` leaves still pass, but each `0x02` event is flagged as a verification failure, even one without `user_profile_id`, and the exit status is `1`. Move to a release that rebuilds `0x02` and keep your existing `--state` file. The failures then clear and the append-only check picks up at the point the previous run reached. This is how `axt-verify` behaves on an unsupported leaf version.